`/advisor` became available on Claude Platform on AWS in Claude Code 2.1.300. Its arrival does not start anything by itself: no advisor runs until the user picks one. The pick can be made in three ways, with the `/advisor` command, with `advisorModel`, or with `--advisor`. An environment variable turns it off:

```bash
CLAUDE_CODE_DISABLE_ADVISOR_TOOL=1
```